Priya runs a ceramics studio and has handed Claude an approved content brief for her summer campaign. Partway through, she mentions that she would like the campaign to use a scheduling app she already pays for, one the skill never names. She wonders whether that ends the conversation.

It does not. She is using canva-creator, the skill in Anthropic's Small Business plugin (GitHub repository anthropics/knowledge-work-plugins) that turns an approved brief into a posting calendar, Canva designs, copy and staged HubSpot posts. The skill describes the connectors it names as "the tested paths, not a wall." When an owner wants the campaign flow to use a tool that isn't connected or isn't listed, the skill instructs Claude to offer another skill, `build-connector`, which sets up the connection. For Priya, the next step in her conversation is that offer of `build-connector` for her app.